**Reordered keys or a low `max_tokens` on a resuming request**

Suppose a client rebuilds a request to resume a Claude turn and the keys come out in a new order. That alone can count as a difference from what the token allows. A field, beta header, user profile or block that differs is also rejected, and so is a `max_tokens` that is set too low. The token stays the same: repair the request and resend it. Resumable Messages (Claude Platform, beta) signals these cases with the 400 code `resumption_request_changed`.